**Ready-made help for month-end close and audit prep**

Accountants who want to get through month-end close or audit prep faster with Claude Cowork do not need to build skills from nothing. A set of close and compliance skills, `/sox-testing` among them, comes packaged as a starting point in one plugin that also handles journal entries, reconciliation, variance analysis and financial statements. That package is the Finance plugin, which a user adds in Claude Cowork.